**Stable or latest Claude Code from apt**

To get every Claude Code release on Debian or Ubuntu as soon as it ships, point apt at the `latest` channel. The word `latest` must appear twice, in the URL path and as the suite:

```bash
echo "deb [signed-by=/etc/apt/keyrings/claude-code.asc] https://downloads.claude.ai/claude-code/apt/latest latest main" \
| sudo tee /etc/apt/sources.list.d/claude-code.list
```

The `stable` channel, typically about a week old, uses `https://downloads.claude.ai/claude-code/apt/stable stable main` in that position. With the signing key already downloaded and verified, follow up with `sudo apt update` and `sudo apt install claude-code`. The channel choice lives in the `deb` line of `claude-code.list`.